# Architecture decision record: Claude access for a language-tutoring app

**Context.** The app is written in Swift for the iOS 27 beta and uses Apple's Foundation Models framework. Claude is reached through Claude for Foundation Models, a beta Swift package. We want to give each learner a daily number of long lessons.

**Decision 1: two models.** Short vocabulary hints stay on Apple's on-device model, which is fast, private and usable offline but sized for lightweight tasks. Long lessons go to Claude, the choice when a task needs larger context, frontier reasoning, or server-side tools such as web search and code execution. Both run through `LanguageModelSession`, so a feature moves between them by changing the `model:` argument.

**Decision 2: credential.** The `auth:` parameter of `ClaudeLanguageModel` has three modes.

| Mode | Purpose | Verdict |
|---|---|---|
| `.apiKey` | Iterating during development | Never released |
| `.proxied` | Routing requests through our own back end | Rejected: we have no server |
| `.appAttest` | Shipping without a back end | Chosen |

```swift
let model = ClaudeLanguageModel(name: .sonnet5, auth: .appAttest(clientID: "clid_..."))
let session = LanguageModelSession(model: model)
```

App Attest leaves no key in the app and no proxy to operate. Verified devices receive short-lived tokens from Anthropic, billed to our workspace.

**Consequences**

- Requests must go to the Claude API at `api.anthropic.com`, from a physical device.
- Attestation shows that the installation is an unmodified build of the registered app. It says nothing about the learner, and the token holds no end-user identity. The daily lesson count is therefore logic in our app.
- Tokens are workspace-scoped, last 1 hour, and allow only sending messages and counting tokens.